**Excluding a child organization that lacks project tag access**

Picture a parent with three child organizations, two of which have access to project tags. A usage or cost request by project that reads all three fails with `400`, whether it groups by `claude_project_id` or filters with `claude_project_ids`, since a parent organization's key needs that access in every organization it reads. The fix in Claude Platform's Usage and Cost Analytics API (beta, `analytics-usage-cost-2026-08-24`) is to list the two eligible organizations and omit the third. The parameter for that list is `organization_ids`, written `organization_ids[]` in curl, `organizationIds` in Java, `organizationIDs` in PHP, `OrganizationIds` in C# and `OrganizationIDs` in Go.